**Onboarding memo: HIPAA readiness for engineers new to the Claude API**

Read this if your organization handles protected health information (PHI), which includes any individually identifiable health information, and intends to process it with the Claude API.

*Which arrangement to pick.* Use HIPAA readiness. Zero data retention (ZDR) is a separate arrangement, and you do not also need it in order to handle PHI.

*Why deletion is not the point.* Under legacy ZDR, Anthropic does not store prompts or responses at rest after the response is returned, except where needed to comply with law or combat misuse. HIPAA readiness makes no demand for immediate deletion. Its protection comes from a wider set of privacy and security safeguards than ZDR applies: encryption, access controls, and audit logging that protect PHI across its whole lifecycle.

*What has to be in place first.* Two conditions must both hold. The organization needs a signed Business Associate Agreement (BAA), and it needs to be HIPAA-enabled. Eligible organizations can handle both from the Claude Console, where they review and execute the BAA and enable HIPAA readiness. Even then, PHI may pass only through supported API features, which Anthropic's feature eligibility table lists.

*Limits to remember.* The Console supports enabling the arrangement, but processing PHI through the Console is not covered. Claude Code is not covered under HIPAA readiness either. Beta features are generally outside the BAA unless the table explicitly lists them as eligible.

*Further reading.* The full HIPAA Implementation Guide, which covers Claude Enterprise and configuration requirements, is in the Anthropic Trust Center at https://trust.anthropic.com/resources.